**Q: We already have a playbook and an escalation matrix written up. I can just hand those over during the ai-governance-legal interview instead of typing it all out, right?**

Right. The cold-start-interview skill of the ai-governance-legal plugin (Anthropic's claude-for-legal repository) tells Claude to assume such information already exists in writing somewhere. Its examples are a company description, playbook, escalation matrix, style guide, handbook, jurisdiction list and matter portfolio. For these, Claude is to prompt for a link or a paste before asking you to type anything from memory. The default ask for anything longer than a sentence is "Paste a link or a doc, or give me the short version." The skill's stated view is that an interviewer who makes people re-type what they have already written has failed the first job of an interviewer.